**Archive and delete requests: hosted purge versus self-hosted cleanup**

Archiving a vault or credential on hosted Claude Managed Agents purges the secrets. A self-hosted server that stores them in your own secret manager behaves differently when deletion in that manager fails: the request to archive or delete succeeds anyway, and the secret stays. Look in the server's log for a failed removal that lists the credential's ID, then delete the secret yourself.